**Why a fullscreen request opened full screen instead of a panel**

A user clicks or presses a key in an MCP App, the app makes a fullscreen request, and it fills the screen instead of opening next to the chat. This is what happens in Claude when the side panel is unavailable and Claude offers full screen mode. Some organizations and some conversations lack the side panel, so a developer building an MCP App cannot count on it being present everywhere.